# How to connect Claude Desktop to a Claude apps gateway and manage spend limits there

The Claude apps gateway is a self-hosted service that signs users in through an identity provider (IdP) and forwards their model requests to the organization's provider. Claude Desktop support is opt-in, and Claude Desktop is also where the gateway's only admin UI appears.

1. **Check the server version.** The gateway server must run Claude Code v2.1.203 or later before Claude Desktop can connect.
2. **Opt the policy in.** Add a `desktop` key to the policy that covers the users who need Claude Desktop.
3. **Point the app at the gateway.** In Claude Desktop's managed configuration, set `bootstrapUrl` to `<listen.public_url>/user/bootstrap`.
4. **Review the group rules.** Model access in Claude Desktop follows the same per-group rules as the Claude Code CLI. The gateway enforces model access by IdP group on the server side. Managed settings work differently: the gateway delivers them per IdP group, and the CLI applies them at the managed settings tier.
5. **Confirm the administrators.** The gateway supports spend limits per user and per group. Members of `admin.admin_groups` can manage those limits from Claude Desktop 4.23118.0 or later once it is connected to the gateway.

Spend limits are the full extent of the admin UI. Everything else is configured in the YAML file, `gateway.yaml`, and a change to that file takes a redeploy. An administrator can adjust one developer's spend cap from Claude Desktop, but adding a telemetry destination means editing the YAML and redeploying the gateway.